**Finding a telemetry destination's last error or success in Java**

Code that looks for `last_error`, `last_error_at` or `last_success_at` directly under `delivery_health` on a beta telemetry destination has to look one level deeper, under `delivery_health.traces`. The deprecated fields were removed on 2026-12-16 in Anthropic Java SDK 3.23.0, which aligned the beta resource's fields with the generally available API, stopped sending a beta value by default, and added telemetry destination support outside beta. After a delete, the identifier in the response is no longer `id` but `telemetry_destination_id`.